At a recruiting agency, the sales operations lead wants each recruiter's logged calls copied into a team spreadsheet. Kofi, who maintains the scripts, also needs to clear out an entry left by his own trial run.

For a single person's call logs, the Zoom Phone API offers three endpoints under `/phone/users/{userId}/call_logs`. The Phone reference in the partner-built Zoom plugin from Anthropic's knowledge-work-plugins repository gives their methods, paths and operation IDs:

```
GET    /phone/users/{userId}/call_logs               phoneUserCallLogs
GET    /phone/users/{userId}/call_logs/sync          syncUserCallLogs
DELETE /phone/users/{userId}/call_logs/{callLogId}   deleteCallLog
```

Kofi uses `phoneUserCallLogs` to get a recruiter's call logs and `syncUserCallLogs` to sync them, both with GET. For the leftover entry he sends DELETE with its `callLogId`. That operation is named simply `deleteCallLog`, with no "User" in the ID, although its path still requires a `userId`. The base URL is `https://api.zoom.us/v2`.